**Q: Some events from `client.beta.sessions.events.list()` come back with no `processed_at`. Are they broken? I'm fairly new to Claude Managed Agents (beta).**

They're fine. An empty `processed_at` means the event is still queued, and the live SSE stream sends it once it has been processed. This matters when you merge history with the stream after connecting. Skip the queued event and leave its ID out of your dedupe set, as in this Python loop:

```python
seen = set()
for ev in history:
    if not ev.processed_at:
        continue
    seen.add(ev.id)
    yield ev
```

Here `history` is the result of the list call. If you added the ID to `seen` anyway, your stream loop would treat the processed copy as a duplicate and discard it when it arrived.